Retries and duplicate stream attempts can follow when a Zoom RTMS webhook endpoint is slow to answer. Avoiding them means returning `200` right away and moving any heavy work off the response path so that it runs asynchronously. When a secret token has been configured, the endpoint should also check the webhook signature. These recommendations make up step 4, "Confirm Webhook Handling Pattern", of the Zoom plugin's RTMS 5-Minute Preflight Runbook in the anthropics/knowledge-work-plugins repository.